**The `Mcp-Name` header on MCP Events requests**

`Mcp-Name` is an HTTP header defined by SEP-2243. The Model Context Protocol Events extension proposal (SEP-3415, created 2026-10-05) requires it on four methods when they travel over the Streamable HTTP transport: `events/poll`, `events/stream`, `events/subscribe` and `events/unsubscribe`. The client MUST set it to the value of `params.name`, which is the event name. The core protocol reads the same field for `tools/call` and `prompts/get`. With the header present, transport intermediaries and load balancers can route and rate-limit per event type without parsing the request body.

```http
Mcp-Method: events/poll
Mcp-Name: incident.created
```